A platform engineer at a food delivery company moves a Slack configuration script from her laptop to a scheduled job. It worked locally, but on the runner every call comes back `401`.

The script uses the Claude Tag API, which is in beta for Claude Enterprise organizations only. Authentication is an Enterprise Admin API key placed in the `x-api-key` header. A `401` has two causes: the header never arrived, or the API doesn't recognize the key inside it.

She should confirm that the scheduled job actually sets the header and that the value is the complete, correct key. Her requests need these headers, the second being the beta header:

```text
x-api-key: <Enterprise Admin API key>
anthropic-beta: experimental-claude-tag-2026-10-21
```

A missing beta header produces a different symptom, a `404` from every endpoint.